An events agency winds down a conference project and wants its teardown script to strip every add-on from the setup that Claude used in the project's Slack channels. The first version sent a request with no field at all, and nothing changed.

In the Claude Tag API, which is in beta for Claude Enterprise organizations only, that setup is a Bundle and the request is Update Bundle Plugins. Leaving `plugin_ids` out changes nothing. To clear the list, send an empty one in the JSON body:

```json
{"plugin_ids": []}
```

The empty list is written `[]string{}` in Go and `List.of()` in Java. With the CLI, pass `--plugin-id '[]'`. Removed plugins can't always be added back, so check that the Bundle won't need them again.